Elastic, Grafana Cloud, and Honeycomb can each receive Claude OpenTelemetry traces as partner platforms listed by Anthropic. Elastic is observability built on open source, Grafana Cloud is a fully managed open observability platform, and Honeycomb is an observability platform. The traces come from the Claude API and the Anthropic SDK, capture the full record of a request, and arrive over the OpenTelemetry Protocol (OTLP).